Kenji maintains a public repository where passers-by often comment on pull requests, sometimes with advice he disagrees with. He wants to know whose words reach the agent that works on those pull requests.

The agent is PR Steward, and in an Anthropic-hosted environment there are two routes by which comments reach its session. First, Anthropic's service sends the session comments and reviews from three groups: the pull request's author, people who have write access to the repository, and bots. A passer-by without write access isn't in those groups unless that person wrote the pull request.

The second route is wider. When the session reads the pull request directly, it can also see what anyone else wrote there. Kenji therefore shouldn't assume that outsiders' comments are hidden from PR Steward just because Anthropic's service doesn't send them to the session.